Freelancers send Amara their drafts every week. As brand manager for a skincare label, she reads each one with the style guide open in another window, marking phrases that sound off and claims that stray from the company's core messages. The checking takes longer than she'd like.

For this job the Marketing plugin for Claude includes a skill called /brand-review. It reviews content against three things: your brand voice, your style guide and your messaging pillars, meaning the core messages a brand has settled on. That differs from the plugin's /draft-content skill, which drafts new material. Amara adds the Marketing plugin and opens /brand-review in Claude Cowork to check the freelancers' text. If her company's admin manages plugins, the Marketing plugin may not be available to her yet.